**Q: Longer cache lifetime means fewer misses, so I set the 1-hour duration everywhere in our Claude API app. Any downside?**

Yes: the write price. The 1-hour prompt cache duration writes at 2x base input, against 1.25x for the default, so it pays only through the misses it actually prevents. It suits loops that wait on a human between turns. On gaps longer than an hour it costs more than the default.

Choose the TTL (the cache's time to live) from data. Measure the gap from the start of one request to the start of the next, since generation time counts against the TTL. Then study how those gaps are distributed and ignore their average, which can blend rapid turns and multi-hour absences into a figure that describes neither.